**Porting structured outputs code to Java**

Code ported to Java from another language can hit a rejection on a schema that worked before. In the earlier SDK, a helper may have stripped constraints like `minLength` and `maximum` and sent Claude a simplified schema, which is what most Claude SDK helpers for structured outputs do. The Claude Java SDK skips that rewriting entirely because it doesn't transform schemas. An unsupported constraint is refused instead, and the mechanism that refuses it is the Java SDK's local schema validation.